**Reading who held a capability grant in the Claude API compliance feed**

An AWS account ID, a Google Cloud project number, or the tagged ID of a workspace or role can each appear in the same string field when a capability grant changes. On `org_capability_grant_added` and `org_capability_grant_removed` records from `GET /v1/compliance/activities`, that field is `principal_id`. The kind of principal is given separately as `aws_account`, `google_cloud_project`, `workspace`, `rbac_role` or `unspecified`, in the field `principal_type`. That list is not fixed: more values may be added over time, so code reading it should handle one it has not seen.